User OAuth tokens for Zoom need their scopes stored at the moment they are issued, according to the Authorization Patterns reference of the Zoom plugin for Claude. The reference says scopes are returned during the OAuth token exchange, not from API calls, and cannot be retrieved from an opaque access token. The app must therefore save the `scope` value in its database alongside the token. For such tokens the example `getTokenInfo` function throws:

```javascript
throw new Error(
  'User OAuth token scopes must be stored during token exchange. ' +
  'Cannot retrieve scopes from an opaque access token.'
);
```